**Telling glibc from musl before repairing a Claude Code install**

Fixing a Claude Code binary mismatch on Linux depends on knowing whether the machine runs glibc or musl, the two C libraries for which Claude Code has binary variants. The steps for a glibc system holding the musl binary differ from those for a musl system holding the glibc binary. One line of output settles it: the word `musl` means musl, while `GLIBC` or `GNU libc` means glibc. That line comes from `ldd`:

```bash
ldd --version 2>&1 | head -1
```